For two years of listings, a job board has cleaned up messy job titles with Claude Opus 4.5 replying directly, no reasoning first. Now the company is moving off the Claude API to a cloud platform, and the developer wants to keep both the model and that behavior.

The destination matters. Claude Opus 4.5, along with Claude Opus 4.6 and Claude Sonnet 4.6, can turn off thinking (via `thinking.type` on the Messages API) on the Claude API, Amazon Bedrock (bedrock-runtime), Claude Platform on AWS, Claude Models on Google Cloud (Anthropic managed and Google managed) and Microsoft Foundry (hosted on Anthropic).

These three models are not listed for it on Amazon Bedrock, which is distinct from bedrock-runtime, or on Microsoft Foundry (hosted on Azure). If the move lands on either of those, Claude Opus 4.8, Claude Sonnet 5 and Claude Haiku 4.5 are listed on both.